**Q: I use Claude on my Android phone maybe a dozen times a day, and I'd love a faster way in. Is there some kind of shortcut I can keep on my home screen?**

Yes, the Claude Android widget is made for this. It sits on your home screen and puts Claude's core features one tap away. From the widget you can begin a new chat, capture an image with your camera, or speak your message through voice dictation, each with a single tap. It works on Android 8.0 Oreo and above. Keep in mind that anything you start from the widget counts toward your usage limit.